Claude Opus 5.6 receives a speed note from the API: a brief addition to the system prompt that states approximately how fast the model writes. The model relies on that figure when it makes rough time estimates. The developer doesn't write the note and can't opt out of it, because no request parameter disables it. Leaving the system prompt out of a request doesn't avoid it either, since Claude Opus 5.6 gets the note in that case too.